Priya builds a desktop assistant that speaks the Model Context Protocol (MCP). Today she finds servers by keeping a hand-edited spreadsheet of links, and she wonders whether anyone is working on a shared way for clients to find and use servers.

The group to follow is the MCP Server Card Working Group. Its group type is Working Group, and its mission is to define mechanisms that make MCP servers easier to discover and use through common discovery mechanisms. The mission has a second half: the group also provides guidance on how this work fits into broader AI standardization efforts around discovery. For Priya, that means both her narrow question about finding MCP servers and her wider question about how that lines up with other AI discovery standards belong to the same group.